A transportation department has connected single sign-on to Claude for Government and verified its email domain. Its first batch of planners still gets turned away. Marcus, the tenant administrator, had assumed that newcomers would land in some catch-all group.

What he lacks is a routing rule. A routing rule is an instruction of the form "if a person matches this condition, place them in this organization." Claude for Government has no default organization and no fallback, so a new person whom no rule matches is refused. Until at least one rule exists, no new person can sign in at all, and a banner on the Identity and access page says that no routing rules are configured.

Marcus fixes it by adding a rule that covers the planners, such as a sign-in rule for the department's verified email domain that targets their organization.